**For our activity log I want to write "approved by <user>" next to each tool call, filled from `actor_sub` in the self-hosted Claude Managed Agents token. Accurate?**

That label would be wrong. With single sign-on, the agent token of a tool call, the JWT that your server signs for the MCP server or gateway, can include the `actor_sub` and `actor_iss` claims. They name the caller that created the session. They say nothing about approval, because the model chooses each call.

A label such as "session created by <user>" matches what the claims mean. Allow for blank entries too, since some tokens can lack `actor_sub`, such as those of a subagent's call or of a session that the server API key created.